# Configuration review: two marketplace entries for Claude Desktop on 3P

A colleague proposes this `allowedPluginMarketplaces` value, which adds two plugin marketplaces:

```json
[
  {
    "source": "git",
    "url": "https://git.acme.example.com/it/claude-plugins.git",
    "ref": "main",
    "credentialKind": "userGit",
    "installationPreference": "required"
  },
  {
    "source": "github",
    "repo": "anthropics/financial-services",
    "installationPreference": "auto_install"
  }
]
```

**Entry 1: no pin on a `"required"` marketplace.** These plugins land on all devices with no prompt, and their hooks and programs execute there. Since `ref` names a branch, whoever can change the marketplace or runs the server controls that code. Replace `main` with a full commit SHA, the pin for a git marketplace, to approve versions before rollout.

The credential doesn't prove that the repository is private. Claude Desktop confirms privacy at each fetch only for unpinned, credentialed repositories on public code hosts like `github.com`. On a self-hosted GitLab or GitHub Enterprise server it skips the test, and plugins install and update even if anyone can read the repository.

**Entry 2: valid, but it follows Anthropic's newest version.** With no `ref`, the pin is optional for this repository, as it is for `anthropics/knowledge-work-plugins`, `anthropics/claude-for-legal`, and `anthropics/life-sciences`. These four also skip the privacy check. Don't add a branch or tag, because `ref` would then have to be a full commit SHA. The exemption never covers `anthropics/claude-plugins-official`.

**Version note.** Before Claude Desktop 19.9903.0, entry 2 behaved as `"available"` until pinned, as did a Git entry with no credential or a `url` entry on your own server. Its plugins begin installing once a device updates. Set `"available"` beforehand to keep them optional, or pin to install one version only.